**Briefing: the Merch Maker plugin at a glance**

**What it is.** Merch Maker appears on the Claude marketplace (claude.com/marketplace/plugins/merch-maker) under the tagline "Turn an idea into merch". It works with the user inside the chat to design custom merchandise.

**Access.** Connecting the plugin involves a sign-in to Merch Maker, which is done with an email code.

**Tools.** The listing names 19 tools. One of them, `account.profile`, has the `account.` prefix, and the other 18 begin with `shop.`:

```
account.profile
shop.browse
shop.cart
shop.choose_product
shop.collections
shop.open_link
shop.orders
shop.pick_design
shop.preview_collection
shop.products
shop.proposals
shop.propose
shop.publish_collection
shop.report_feedback
shop.round_status
shop.set_destination
shop.unpublish_collection
shop.update_cart
shop.update_collection
```

**Boundary on purchases.** The tool list includes the names `shop.cart`, `shop.update_cart` and `shop.orders`, but buying is kept outside the conversation. Payment and checkout happen securely on merchmaker.ai, never in the chat. According to the listing, Merch Maker never places an order on its own and never takes payment on its own. The final step belongs to the user, who confirms the purchase and pays on the checkout page.

**Summary of locations.** Design work happens in the chat, the email-code sign-in happens at the moment of connection, and merchmaker.ai handles checkout and payment.